Several students in Dana's fourth-grade class always finish ten minutes early, and she also likes to end lessons with a question that makes everyone look back. She wants to know whether a tiered set built with Claude plans for both.

It does. In Anthropic's k12-lesson-differentiation skill, the `shared` block of `differentiation.json`, where content used across the teacher plan and three tier documents is registered once, includes two entries for these moments.

`anchor_activity` is the early-finisher task. The skill has Claude write it in student-facing second person, addressing the student as "you", with directions only and no rationale. A student who finishes early reads what to do without an explanation meant for the teacher. `reflect_prompt` is the closing reflective question, the one Dana's class answers at the end.